Commits that follow your format and end without a `Co-Authored-By` trailer need more than an instruction in the prompt: Claude Code's trailer, pull request footer and built-in commit workflow instructions should be turned off too. To check the outcome, stage some changes, run the agent and inspect the new commit with `git log -1`. In the TypeScript Claude Agent SDK, these `options` for `query()` produce that result:

```typescript
options: {
  systemPrompt: {
    type: "preset",
    preset: "claude_code",
    append: "Write commit messages as: <ticket id>: <summary>. Add no trailers."
  },
  settings: {
    includeGitInstructions: false,
    attribution: { commit: "", pr: "" }
  },
  allowedTools: ["Bash(git commit *)"]
}
```